**I assumed the thumbs-down icon under Claude's replies was only a way of saying "bad answer". Claude just wrote something I think should be reported. Do I have to leave the chat to do that?**

No, you can start from inside Claude. The "thumbs down" button on Claude's response is how you reach Anthropic's built-in reporting tool. Find the response that concerns you, click "thumbs down" on it, and the reporting process begins. Anthropic describes this tool as part of its commitment to user safety across its products. The button is one route among several: additional reporting options are linked from the Claude Help Center article "Report a Concern: Australian DIS Standard compliance".